If your app holds a customer's Claude API key and you want them to keep paying without it, use Linked billing from the Claude Platform OAuth beta. The key's job is taken over by your operator service account, and the setting that directs the charge to the customer is `bill_to: "user_profile"` inside `billing_policy`. Before switching, the customer must be linked and their `connection_id` saved. Afterward, remove the stored key and tell the customer that you removed it.